# Questions and answers on managing user profiles in the Claude API

User profiles let a platform register its end customers with the Claude API and name one on each request.

**How can a list of profiles be sorted?**
By creation time or by name. `UserProfileListOrderBy` accepts `created_at`, which is the default, and `name`. Name sorting is case-insensitive, and profiles without a name come last. `UserProfileListOrder` sets the direction to `asc` or `desc`.

**How does a platform record that it has restricted a customer's account?**
Through `UserProfileExternalUserAccountStatus`, which has three values. Besides `active`, there is `suspended`, for an account that the platform has restricted and may restore, and `blocked`, for one that the platform has barred.

**Does marking an account `blocked` change what Anthropic reports?**
No. That status holds only the platform's decision. Statuses that Anthropic reports for the profile, such as its status in a program (a set of capabilities or exemptions that Anthropic approves), are Anthropic's decisions and do not move with it.

**Why would a request fail with `user_profile_not_found` if the ID once worked?**
The error, sent with HTTP status 400, covers a profile that is no longer active as well as one that does not exist in the organization.

**Can that error occur when the request names no profile ID?**
Yes. A request can depend on a profile by naming a resource that is bound to it, and an External Key is one such resource.

**How is an end customer sent to the Verification Portal?**
The platform calls Create Action URL, `POST /v1/user_profiles/{user_profile_id}/action_urls`, which makes a link that sends that profile's end customer to the portal.